**Q: The claude-cookbooks research agent has a `/health` route, so Modal will notice and replace the sandbox if the server crashes, right?**

No. According to the Modal hosting guide in Anthropic's claude-cookbooks repository, Modal does not probe `GET /health`. It keeps the sandbox running until the `timeout=` value passed to `Sandbox.create` expires. If the server process inside the sandbox dies, the sandbox itself stays up, and requests to the agent fail until the timeout reaps it. The agent image does expose `/health` as a liveness check that returns `{"status": "ok"}`, but on this tier Modal doesn't call it, so a dead server can sit inside a running sandbox for the rest of the timeout.